**Q: What does the `/architecture` command in Anthropic's Engineering plugin actually do?**

It either writes an Architecture Decision Record (ADR) or evaluates a system design. The `architecture` skill lives at `engineering/skills/architecture/SKILL.md` in the Engineering plugin, which is part of Anthropic's anthropics/knowledge-work-plugins repository on GitHub. You invoke it as a slash command, followed by whatever you want it to work on:

```
/architecture $ARGUMENTS
```

The skill's argument hint is "<decision or system to design>", so the text after the command should name either a choice you need to make or a system you need designed. The Engineering plugin is primarily designed for Cowork, Anthropic's agentic desktop application, and it also works in Claude Code.